**Q: Our privacy policy sweeps with the privacy-legal plugin can turn up a long list. Is there a better way to view lots of findings than scrolling the report?**

A dashboard is the option for that. The `policy-monitor` skill, in the privacy-legal plugin of Anthropic's claude-for-legal repository, tells Claude to offer one when a sweep surfaces more than about 10 drift findings (places where the privacy policy lags behind practice), or any time you ask. The offer is shaped for this output. It covers counts by surface, meaning policy clause, PIA (privacy impact assessment), DPA (data processing agreement) or triage. It also covers counts by severity and a sortable grid of findings that shows each one's source artifact and recommended remediation.